Later pages of a Claude API list can load on demand while a C# loop is running. In the Anthropic C# SDK, you await the list call once to get a page, then iterate over an asynchronous sequence that requests further pages when the loop needs them. The sequence is an `IAsyncEnumerable`, so the loop keyword is `await foreach`. The method on the page that produces it is `Paginate`. Below, `parameters` stands for the list request's parameters:

```csharp
var page = await client.Messages.Batches.List(parameters);
await foreach (var item in page.Paginate()) { Console.WriteLine(item); }
```